**Detach Bundle (Claude Tag, beta organization API)**

Detach Bundle detaches a Claude Tag Bundle from a Slack channel or a Slack workspace.

```
DELETE /v1/organizations/claude_tag/bundles/{bundle_id}/targets/{target_id}
```

The path names the Bundle with `bundle_id` and the Bundle Target, which represents the attachment to a channel or workspace, with `target_id`. A repeated detach returns 404. The endpoint is part of the Claude platform's beta organization API.